"Self-hosted sandbox demo (webhook providers)" is the name of the webhook-demo agent in the anthropics/claude-quickstarts repository. It runs on the model `claude-opus-5-5`, and its description reads "A general assistant whose tools run in a sandbox you host on a cloud provider". These three values are set in the frontmatter of `agents/webhook-demo.md`, which `ant apply` sends as the agent's configuration:

```yaml
name: Self-hosted sandbox demo (webhook providers)
description: A general assistant whose tools run in a sandbox you host on a cloud provider
model: claude-opus-5-5
```